The maintainer of an open-source wrapper library for a board-game rules assistant wants a validation step that warns contributors about bad settings before a request is sent. So far she has built the list by trial and error, changing one option at a time and noting which calls Claude Opus 5.6 (`claude-opus-5-6`) rejects.

That list is already written down. The migration guide for Claude Opus 5.6 has a part titled "Request requirements," which covers the settings that can return a 400 error, such as forced tool use, prefill, and sampling parameters. It is at https://platform.claude.com/docs/en/models/opus-5-6/migration-guide#request-requirements.

Building the validation rules from that page fits her goal better than probing, since probing finds only the options she thought to test. The three settings named here are examples, so she should read the page itself for what it covers.